**Surely Managed Agents takes search results only on Anthropic's own API?**

*That was my understanding, which is why I ruled out the cloud offerings for our retrieval agent.*

The list is wider than that. Using `search_result` blocks (your own content, labeled with a source and title) with Managed Agents is available for all models on three platforms: the Claude API, Claude Platform on AWS, and Claude Models on Google Cloud (Anthropic managed). The remaining platforms, namely Amazon Bedrock, Amazon Bedrock (bedrock-runtime), Claude Models on Google Cloud (Google managed) and Microsoft Foundry, list only the Messages API for this feature. Wherever you use Managed Agents, send the blocks in tool results, set `citations.enabled` to `true` on each one, and expect no citations in `agent.message` events.